After rolling out an update, a platform engineer named Ingrid hears that some developers see a dated notice about safety checks in Claude Code, while colleagues on older installs see nothing. She needs to explain the difference.

The version accounts for it. From Claude Code v2.1.348, two messages about auto mode can appear:

```
Auto mode's built-in safety check ends by <date>
Starting <date>, auto mode will require server-side safety checks
```

Here `<date>` stands for the date shown in the actual message. Both notices relate to server-side classifier review, and the Claude Code error reference sends readers to the topic "Server-side classifier review" for them. Ingrid checks who is on v2.1.348 or later, notes the date her developers see, and reads that topic to learn what the notice means.